# How to Run User OAuth in a Zoom Team Chat Browser Demo

A browser demo that posts to Zoom Team Chat as a user needs the Team Chat API. For messages or actions that should appear as a user, the team-chat skill of the partner-built Zoom plugin (in Anthropic's knowledge-work-plugins GitHub repository) specifies User OAuth with the authorization code flow.

**1. Keep the two OAuth URLs apart.** The skill notes that they are easy to mix up, and they differ only in the last path segment:

```
authorize step:                 https://zoom.us/oauth/authorize
token step (all grant types):   https://zoom.us/oauth/token
```

The first address belongs to the authorize step. The second belongs to the token step and serves every grant type.

**2. Let the app complete the whole flow.** For browser demos, the skill advises finishing OAuth end-to-end in the app to avoid copy/paste mistakes. It lists the stages in this order:

1. State verify
2. Callback
3. Code exchange
4. Token store

The app itself should carry out all four stages, from verifying the state to storing the token.

**3. Send the message as the user.** The typical Team Chat API endpoint for this is:

```
POST /v2/chat/users/me/messages
```

A message sent through this user-level API appears as coming from the user.

**Check before the demo.** Confirm that the authorize step points at `https://zoom.us/oauth/authorize`, that the token step points at `https://zoom.us/oauth/token`, and that no stage of the flow depends on copying a value by hand.